`mcp-tunnel`, `mcp-tunnel-token` and `mcp-tunnel-cert` are the Kubernetes Secrets to delete when tearing down a Helm deployment of an MCP tunnel on Claude Platform (research preview). With programmatic access, the setup component creates a single Secret named after the release. Without it, the operator creates `mcp-tunnel-token` and `mcp-tunnel-cert` by hand. This command removes whichever apply:

```bash
kubectl -n mcp-tunnel delete secret \
  mcp-tunnel mcp-tunnel-token mcp-tunnel-cert \
  --ignore-not-found
```